With his key in place, the founder of a restaurant-inventory app wants to know what gets created first and where he can watch the agent do its first job.

Anthropic's launch-your-agent skill for Claude Code launches v0, the first version, on Claude Managed Agents in a fixed order:

environment → agent → session → outcome kickoff

The environment is the sandboxed place where work executes, the agent holds the model, system prompt and tools, and the session is the run itself. The outcome kickoff starts the work against his definition of done, and it is run on eval case 1, the first of the test examples he supplied in the interview.

After the kickoff, Claude watches the stream and hands him the Console link for the workspace that his API key belongs to. Live observability stays in the Console.